Does the program need the finished message once a Claude API stream ends? If it only processes events as they pass, it can save memory: the Anthropic TypeScript SDK accumulates no message object for `client.messages.create({ ..., stream: true })`, which yields just an async iterable of events. If it wants event handlers and an accumulated result, and accepts higher memory use, the call to pick is `client.messages.stream(...)`:

```typescript
const client = new Anthropic();

const stream = client.messages
  .stream({
    model: "claude-opus-5-6",
    max_tokens: 1024,
    messages: [{ role: "user", content: "Say hello there!" }]
  })
  .on("text", (text) => console.log(text));

const message = await stream.finalMessage();
```